**Preferring the result with fewer changes**

When two versions of a Claude API setup measure the same, the one carrying fewer changes is the better result. A measured latency search on an eval applies this preference to its chosen configurations. Suppose a change was included to shorten a wait, and switching it off alone leaves that wait with no measurable difference: the change leaves the result, even though it had earned the status "kept" earlier. The check happens during the stage called "remove each kept change once."